The pull policy of the sandboxes chart, `image.pullPolicy` in `cma-values.yaml`, affects how self-hosted Claude Managed Agents on Kubernetes copes with an unavailable registry. Left at its default, sandboxes can't start during the outage. Set to `IfNotPresent`, they use images that the nodes already hold.

```yaml
image:
  registry: us-docker.pkg.dev/my-project/cma
  pullPolicy: IfNotPresent
```

This policy comes with a rule: never reuse a tag, because nodes would go on running the old image.